**Automatic Node.js dependency install for Claude Code plugins**

The dependency install puts the npm or Bun packages from a plugin's own `package.json` into the plugin's cached version directory, so its hooks and MCP servers can load them. Claude Code runs it each time it creates such a directory: when you install a plugin, when it updates a plugin to a new version, and at session start when an enabled plugin isn't cached yet, such as on a new machine. The plugin root must contain both a `package.json` and a supported lockfile. No setting or environment variable disables the install.